After acquiring a competitor, an event-photography marketplace owns two caption generators built on Amazon Bedrock. The engineering manager must choose which to move first to Claude Platform on AWS, the Claude API that Anthropic operates through AWS, and wants the quicker job.

The first generator uses Claude in Amazon Bedrock (`bedrock-mantle`). Its request bodies are already in Messages API format, so four things change:

1. The base URL becomes `aws-external-anthropic.{region}.api.aws`.
2. The SigV4 signing service name becomes `aws-external-anthropic`.
3. Model IDs lose their prefix, so `anthropic.claude-haiku-4-5` becomes `claude-haiku-4-5`.
4. The `anthropic-workspace-id` header is added to inference and resource requests.

The acquired generator calls the Converse API on `bedrock-runtime`. It needs those same changes, and its request and response shapes must also be rewritten to the Messages API format. InvokeModel callers face that rewrite too. The `bedrock-mantle` generator is the smaller job.